**Since MCP resources are more efficient, I'm planning to expose everything as a resource and drop tools entirely. Any reason not to?**

There are two cases where tools remain the better choice in MCP (Model Context Protocol). The first is dynamic operations. The second is when you need the AI to decide whether to access certain information based on the conversation context.

Resources work differently: they are data that the server exposes for your code to place directly in the prompt, so Claude gets the content immediately with no tool call. That suits static or semi-static content that is frequently referenced. When the model should judge from the conversation whether it needs a piece of information, or when the work is a dynamic operation, use a tool.